Editors at a cookbook publisher had two questions about their recipe-formatting agent: why was a chapter approved or sent back, and how many tokens did each check report? The developer was about to add a second model call to summarize the verdicts.

Claude Managed Agents (beta) already supplies both. In a session with an outcome (a task and rubric sent as `user.define_outcome`), each `span.outcome_evaluation_end` event carries a text `explanation` of the result, such as "All 12 criteria met: ...". It also has a `usage` object with `input_tokens`, `output_tokens`, `cache_creation_input_tokens` and `cache_read_input_tokens`, along with the event's `id` and `processed_at` timestamp.

In Python, with the event's JSON as a dictionary:

```python
def show_review(event):
    usage = event["usage"]
    print(event["id"], event["processed_at"], event["result"])
    print(event["explanation"])
    print(usage["input_tokens"], usage["output_tokens"],
          usage["cache_creation_input_tokens"],
          usage["cache_read_input_tokens"])
```

The grader's reasoning while it runs stays opaque.